The Compliance API makes Claude Code (local mode) and Cowork (local mode) sessions available for review under the HIPAA configuration, provided the Compliance API is turned on for the Claude Enterprise organization. Sessions are readable for up to 30 days, and this access is covered under Anthropic's Business Associate Agreement (BAA). One exception applies: Claude Code sessions aren't captured while the organization has zero data retention (ZDR) for Claude Code.